**Finding my session in the self-hosted Claude Managed Agents console**

*The Compose stack is back up with the mock sign-in provider. What address do I open, who do I log in as, and is the view read-only?*

Using a browser on the machine that runs the stack, go to `http://127.0.0.1:8400/`. Click **Continue with SSO** and choose **alice**, who is the demo administrator. Then select **Sessions** in the sidebar and pick your session.

You can do more than read. The page updates while the agent works, and it lets you send the agent a message. These steps assume the stack was started with `COMPOSE_FILE=docker-compose.yml:docker-compose.oidc.yml`, since the console requires single sign-on. Use only throwaway data with the mock provider, which gives an administrator's token to anyone who reaches it.